Which credential should go into the deployment job? A developer for a museum audio-guide app is automating the hookup of the museum's own encryption key to Claude Platform, and the only secret she has stored so far is the API key that the guide uses to generate narration.

A customer-managed encryption key (CMEK) is set up through the Admin API, and its three calls (create the external key, validate it, attach it to a workspace) require an access token with the `org:admin` scope. She puts that token in `ANTHROPIC_AUTH_TOKEN` and removes the API key from the job's environment, because the SDK and the `ant` CLI send the API key when both variables are set:

```bash
export ANTHROPIC_AUTH_TOKEN="<access-token-with-org:admin-scope>"
unset ANTHROPIC_API_KEY
```

These calls apply to Claude Platform. Claude Enterprise, Claude Platform on AWS, and Claude Models on Google Cloud (Anthropic managed) each use different CMEK setup steps.